Safe actions can be blocked in Claude Desktop on third-party (3P) if the LLM gateway drops a check result and the built-in check of risky actions is absent. A gateway therefore has to pass four things through without modification: the `anthropic-beta` value and the `safeguards` session details going out, and `safeguard_results` and tool-use IDs coming back. These are the gateway's obligations for server-side Auto mode checks, whose key is `inferenceGatewayAutoModeServerChecks` (since 4.16336.0, deprecated for Auto mode).